**Running agent sessions through a Google Cloud project**

Agent sessions can be run with Google Cloud handling access and billing. In beta, a team gets cloud or self-hosted sandboxes, scheduled deployments, session budgets, permission policies, vaults, memory stores, GitHub access, outcomes, event deltas, async tools and agent configurations. Multiagent orchestration is in beta too, as are its dynamic workflows and session threads. The MCP connector and the Files API are among the Messages API features that carry over, with details under **Availability** on each feature's page. All of this is Claude Managed Agents, offered through Claude Models on Google Cloud (Anthropic managed).